Lab technician Ines lets Claude Code run shell commands while she tidies up folders of microscope images. She does not want removals forbidden outright, but she wants to be consulted before each one.

The Permission Confirmation pattern asks the user before dangerous operations. It is listed in the hook patterns reference of the plugin-dev plugin, in Anthropic's anthropics/claude-plugins-official repository. A prompt-based hook, written as instructions, sits on the `PreToolUse` event with the matcher `Bash`:

```json
{
  "PreToolUse": [
    {
      "matcher": "Bash",
      "hooks": [
        {
          "type": "prompt",
          "prompt": "Command: $TOOL_INPUT.command. If command contains 'rm', 'delete', 'drop', or other destructive operations, return 'ask' to confirm with user. Otherwise 'approve'."
        }
      ]
    }
  ]
}
```

The command text reaches the prompt through `$TOOL_INPUT.command`. If it contains 'rm', 'delete', 'drop' or another destructive operation, the prompt says to return 'ask', to confirm with the user; otherwise it says to return 'approve'. The stated use is user confirmation on potentially destructive commands.